**I searched RFC 9162 for how the Access Transparency log orders and encodes JSON in its leaves and came up empty. Am I in the wrong document?**

For that question, yes. Anthropic's Access Transparency transparency log (beta) draws on two different RFCs. A leaf, the log entry that a new Access Transparency event becomes, uses the JSON Canonicalization Scheme from RFC 8785 (https://www.rfc-editor.org/rfc/rfc8785). RFC 9162 (https://www.rfc-editor.org/rfc/rfc9162) supplies the Merkle tree and the inclusion and consistency proof algorithms.

A verifier of your own uses both. Consult RFC 8785 when you rebuild the leaf for an event, and consult RFC 9162 when you check that the event's inclusion proof reproduces the signed root hash in the log's checkpoint.